# Incident note: a TypeScript agent whose tool failures left no trace

**System.** An order-lookup agent calls the Claude API with `claude-opus-5-6` through the TypeScript SDK's tool runner, the beta helper that executes tools and manages the request/response loop.

**Symptom.** The lookup tool threw exceptions for an afternoon, yet the process never crashed and the logs showed no failure.

**Cause.** Two default behaviors combined. The runner catches an exception thrown by a tool and hands it to Claude as a tool result marked `is_error: true`, holding the exception's message without the full stack trace. Also, only the Python SDK logs a failed tool, so the TypeScript SDK recorded nothing.

**Fix 1: log inside the tool.** The tool function now catches the exception, logs it, and rethrows it.

**Fix 2: stop on errors.** The loop asks for the tool results before they are sent to Claude. `lookupOrder` is the team's tool.

```typescript
const runner = client.beta.messages.toolRunner({
  model: "claude-opus-5-6",
  max_tokens: 1024,
  tools: [lookupOrder],
  messages: [{ role: "user", content: "Look up my latest order." }]
});

for await (const message of runner) {
  const results =
    message.stop_reason === "tool_use" ? await runner.generateToolResponse() : null;

  if (results && typeof results.content !== "string") {
    for (const block of results.content) {
      if (block.type === "tool_result" && block.is_error) {
        throw new Error(`Tool failed: ${JSON.stringify(block.content)}`);
      }
    }
  }
}
```

Replacing the `throw` with a `console.error` call would record the error and let Claude deal with it.

**Fix 3: turn on SDK logging while investigating.** `export ANTHROPIC_LOG=info` enables the SDK's logging, including request and response detail, and `export ANTHROPIC_LOG=debug` is more verbose. The TypeScript, Python, and Java SDKs read this variable, while the Go, Ruby, C#, and PHP SDKs do not. It doesn't replace Fix 1.